**The database migration in a failed upgrade**

The database migration in self-hosted Claude Managed Agents is the schema change that runs before the servers start, and it is safe to repeat. Recovery from a failed upgrade therefore has three steps: read the migration log and the server log, fix the cause that they reveal, and start the new release again.